A skill that calls `type: agent` mocks many times can use up the call budget that those mocks share within one `claude plugin eval` run in Claude Code. The first call beyond the budget ends the run and leaves it with a score of 0. Raising `max_turns` in the case is the fix, since the budget is four times that setting. The aborted run reports the reason "mock call budget exceeded".